**Questions from a developer whose organization pays by invoice**

These answers concern Linked billing apps on Claude Platform, which customers link their organizations to and which can then bill requests to those customers. The feature belongs to Claude Platform OAuth, a Beta Service that can change and might not be suitable for production use. "Invoiced billing" refers to the app owner's organization being invoiced by Anthropic for API usage, with no prepaid credits.

**Can we skip testing?**
No. The app begins in testing like any other. Only people on its **Test users** list can link, and each of them must set a monthly spend cap of $50 USD or less.

**How much of the process is different, then?**
Three things, all after testing: Anthropic doesn't review the app when you publish, publishing calls for no domain proof or homepage, and changes to the live app bypass the domain check, confirmation, and review.

**Our redirect URI is on `auth.example.com` and our site is `app.example.com`. Is that a blocker?**
Not with invoiced billing. For other apps, a homepage on `app.example.com` doesn't cover that sibling subdomain. Yours proves no domain, and the redirect URI rule doesn't apply to it. You could publish with no homepage at all.

**Is anything still required before we publish?**
Client authentication must be set up first. You also need the Admin role in your organization.

**When does an edit to the live app get saved?**
On clicking **Save changes**, or on uploading or removing a logo. Nothing follows the save: the Console checks no domain and asks for no confirmation, and Anthropic starts no review.